**Turning a finished NDA review into something repeatable**

To make a good NDA review repeatable, stay in the Claude chat where it was done and ask Claude to save its method. The request should give a name, say that any reviewer on the team can run it on a new NDA, and tell Claude to keep every step and its order. It should also state that sending, signing, or forwarding anything is never allowed. Once Claude is done, save the result, which is a skill called, for example, `nda-first-review`. This route depends on skills being turned on for you.